**Avoiding the cache-write cost when a blocked Claude Fable 5 turn moves to Claude Opus 4.8**

Moving a conversation to a different model usually triggers a cache write, costing 1.25× (5-minute TTL) or 2× (60-minute TTL) the base input-token price. A fallback from Claude Fable 5 to Claude Opus 4.8 after a safety classifier block is the exception: the Opus 4.8 input is charged at 10% of its base input price, which is the cache-read rate for those tokens. Nothing has to be done under server-side fallback. Client-side fallback obtains the rate by redeeming the `fallback_credit_token`.